# Reading and changing the Claude Code managed settings configuration

The beta organization section of the Claude API has a resource called the Claude Code managed settings configuration. It covers two things about an organization: its Claude Code managed settings mode and its RBAC Group order, where RBAC is short for role-based access control. Two endpoints work on this resource. They share one path and differ in their HTTP method.

```
GET  /v1/organizations/claude_code/managed_settings/configuration
POST /v1/organizations/claude_code/managed_settings/configuration
```

The `GET` form is named Get Claude Code Managed Settings Configuration. It retrieves the organization's managed settings mode and the RBAC Group order, so both values are available from one endpoint.

The `POST` form is named Update Claude Code Managed Settings Configuration. A caller can use it to change the mode, the RBAC Group order, or both. The change happens in one atomic write, which means that an update touching both values is applied as a single unit.

The mode itself has a named type in the beta API, `BetaClaudeCodeManagedSettingsMode`. It is a union, a type whose value takes one of several alternative forms, and it has two members:

```
BetaClaudeCodeManagedSettingsMode =
  BetaClaudeCodeManagedSettingsOrganizationMode
  or BetaClaudeCodeManagedSettingsRBACGroupsMode
```

An organization's mode is therefore represented either as `BetaClaudeCodeManagedSettingsOrganizationMode` or as `BetaClaudeCodeManagedSettingsRBACGroupsMode`. Code that handles the type has these two cases to cover.